**Shaping How Claude Code Works: Agents, Styles, Models and Commands**

Claude Code, Anthropic's agentic coding tool for the terminal, gained several ways to customize its work between versions 1.0.54 and 1.0.81. They fall into four groups.

The first is the custom subagent, an agent that the user creates for a specialized task. Version 1.0.60 introduced subagents, with `/agents` as the command for getting started. Calling one became quicker in 1.0.62, which added @-mention support with typeahead: typing `@<your-custom-agent>` invokes that agent. Model customization followed in 1.0.64, so that a user could specify which model an agent should use.

Slash commands, the commands typed with a leading slash, form the second group. Custom slash commands received an `argument-hint` field in their frontmatter in 1.0.54. Version 1.0.57 made it possible to specify a model in a slash command, and 1.0.70 allowed @-mentions inside slash command arguments.

The third group concerns the model for the session. Version 1.0.69 upgraded Opus to version 4.1. A later release, 1.0.77, added Opus Plan Mode, a setting in `/model` that runs Opus only in plan mode and Sonnet otherwise.

Output styles make up the last group. They were released in 1.0.81, together with two new built-in educational styles called "Explanatory" and "Learning".

Model choice appears three times in this history. It arrived for slash commands in 1.0.57, for agents in 1.0.64, and for the split between plan mode and other work in 1.0.77.